**`items.traces.endpoint_url`**

`items.traces.endpoint_url` is a read-only String in the Anthropic Terraform provider's `anthropic_telemetry_destinations` data source. It gives the full URL that the API posts traces to, exactly as registered, and it is `null` if the destination doesn't have one. For a `null` value, the API takes the destination's top-level `endpoint_url`, the base URL of its OTLP/HTTP endpoint, appends `/v1/traces`, and posts traces there.

```
items.traces.endpoint_url   # full URL for traces, or null
items.endpoint_url          # base URL; /v1/traces is appended when the above is null
```